**When a vulnerability scan stops before the report exists**

An interrupted Claude Security plugin scan in a Claude Code session doesn't always have to be restarted. First look at what the session says. If it tells you that safeguards stopped one of the agents doing the scan, begin a new scan, because that run can't be continued. Otherwise, leave both your checkout and the scan's `CLAUDE-SECURITY-<timestamp>/` directory exactly as they are. Go back to the session where the scan ran, resuming it if it was closed, and enter `/claude-security continue the scan` at the prompt.